**Reading a browser request: which operation, which arguments**

To act on a browser call from Claude, your application needs to know that the call belongs to the browser, what operation it names, and what arguments it has. A `tool_use` block from the browser use tool (`browser_toolset_20260801`) answers these in three fields. `"toolset_name": "browser"` marks the toolset. The operation, such as `navigate`, is in `name`. The arguments, such as `{ "url": "https://example.com/docs" }`, are in `input`, which never repeats the operation under an `action` field. The surrounding response signals pending calls with `stop_reason: "tool_use"`.